**Unset in both places does not mean equal in both places**

Imagine a prototype that calls the Claude Messages API directly and a production agent that runs in Claude Managed Agents, both on one model and neither naming how many tokens Claude should spend. They may still be running at different levels. The direct call inherits the model's own default, while the agent receives a Managed Agents default, which for some models is another level. The unnamed setting is effort: `output_config.effort` in the Messages API, and `effort` on the agent's model object or session model override in Managed Agents.